"Special assays or procedures required" is an entry in Section 8.2 of the clinical trial protocol template in the anthropics/healthcare clinical-trial-protocol skill. Its examples are immunology assays, pharmacokinetic studies, flow cytometry assays, microarray and DNA sequencing. For research laboratory assays, writers include the specific assays and the estimated volume and type of specimen for each test. If more than one laboratory is used, they specify which assays each performs. Special instructions for preparing, handling, storing and shipping specimens are briefly explained in the protocol, with detailed discussion in the study's MOP, its companion document for procedural detail.